A community college instructor is preparing a lecture for first-year business students, and one of them has already emailed to ask how the new self-directed tools differ from the spreadsheet and accounting programs they use every day.

The 2026 State of AI Agents Report, published by Anthropic, draws the line clearly. Traditional software waits for human input. AI agents, by the report's description, reason through problems, make decisions, and take action autonomously, which means they act without waiting for a person's input.

The report also gives the range of work involved: agents handle "everything from multi-step coding workflows to cross-functional business processes," that is, processes that span several departments. The instructor can put the contrast on one slide, with "waits for input" on one side and "reasons, decides, acts" on the other, attributing the definition to Anthropic's report.